# Troubleshooting Claude apps gateway sign-in on Cloud Run

These entries apply to the Google Cloud example of Claude apps gateway, with Google Workspace as the OpenID Connect (OIDC) identity provider. That example is not a supported production deployment.

**`/login` rejects the `*.run.app` URL.** This is expected on a fresh deploy. The URL resolves publicly by default, and the gateway's private-network check turns public addresses away. Read the Cloud Run logs to confirm that the container booted, then arrange a privately resolvable hostname through an internal Application Load Balancer or through internal-only ingress with private DNS. Cloud Run creates neither.

**The URL still resolves publicly in the no-load-balancer setup.** Leaving `listen.public_url` as the `*.run.app` URL depends on infrastructure that the network team must already run. Check each piece: a Private Service Connect endpoint for Google APIs, a Cloud DNS private zone pointing `*.run.app` at it, and routing from on-premises to that endpoint.

**Requests stop at Cloud Run's invoker IAM check.** Gateway clients send no GCP token, so the check must admit unauthenticated traffic. The gateway's own OIDC sign-in authenticates the request at the container, and `allowed_email_domains` decides which domains get in. Deploy with `--no-invoker-iam-check`, which is compatible with Domain Restricted Sharing and involves no `allUsers` binding. Where the organization forbids that flag, use `--allow-unauthenticated`, which grants `run.invoker` to `allUsers`. Whichever you pick, leave `--ingress` set so that only the corporate network reaches the service.

**Group-based entries in `managed.policies` have no groups to match.** Google leaves the `groups` claim out of its id_tokens. Either configure `oidc.google_groups`, which queries the Admin SDK Directory API through a service account with domain-wide delegation, or match on `email_domain`.